**Q: Is evaluator-optimizer something I switch on with Claude? I've decided it matches my feature, so am I mostly finished?**

Not yet. Identifying a workflow pattern does nothing on its own, and you still have to write the actual code that implements it. Patterns such as evaluator-optimizer, where a producer creates output and a grader evaluates it until it's accepted, are repeatable recipes for implementing your own features with the Claude API. Their value is that they have worked well for other engineers, which makes them worth understanding and applying to your projects. For your feature, that means coding the producer step, the grading step, and the loop that carries feedback back to the producer.